Shoppers using a paint store's color adviser say it forgets: after it recommends sage green, "which trim goes with that?" gets a puzzled reply. The backend sends only the newest question to Claude Opus 5.6.

By default the Claude Messages API is stateless, so each request must carry the full conversation history. Every turn adds two entries to `messages`: an `assistant` message with the previous response's `content` array, unchanged, and then the new `user` message. In the Python SDK:

```python
import anthropic

message = anthropic.Anthropic().messages.create(
    model="claude-opus-5-6",
    max_tokens=1024,
    messages=[
        {"role": "user", "content": "Suggest a kitchen wall color."},
        {"role": "assistant", "content": [{"type": "text", "text": "Try sage green."}]},
        {"role": "user", "content": "Which trim goes with that?"},
    ],
)
```

In production the `assistant` entry is copied from the actual response. During tool use, its `thinking` and `tool_use` blocks must go back as they came.